Seat and fare questions about Indian Railways trains are served in Claude by the tools `check_seat_availability`, `find_confirmed_seats` and `get_fare`. For a PNR, meaning a booking's reference number, the tools are `check_pnr_status`, `track_pnr` and `stop_tracking_pnr`. These six are part of the tool list of the RailCore connector, which answers railway questions inside a Claude conversation.